Must use this value is the choice that locks a Config setting for every organization in a Claude for Government tenant. A tenant administrator opens Config in the tenant view, sets the value, chooses Must use this value, and saves. For example, under Appearance the administrator turns on the Claude Desktop banner, enters its text, and locks it. In each organization's Config, the banner then shows as locked and cannot be changed there.